**Why a Claude API key is rejected when listing an environment's work**

If a request for an environment's work items is refused while carrying a Claude API key, the credential is the wrong kind. The call expects the environment key, sent as `Authorization: Bearer` followed by that key. A shell variable called `$ANTHROPIC_API_KEY`, as in Anthropic's sample curl command, works only when it holds the environment key. This rule belongs to the beta List Work Items endpoint of the Claude API, `GET /v1/environments/{environment_id}/work`. On Claude Platform on AWS or Claude Models on Google Cloud (Anthropic managed), that platform's credentials apply.